Warehouse pickers keep a stock lookup app open through eight-hour shifts. Its developer has learned that Claude access on a verified device lasts 1 hour, and he worries the assistant will go silent before lunch.

It won't need any code from him. With `.appAttest` in Claude for Foundation Models, the beta Swift package for Apple's Foundation Models framework on the OS 27 betas, the package manages the whole exchange. The first time the app uses Claude on a device, it requests a challenge from Anthropic, attests the device with Apple's `DCAppAttestService`, and trades the verified attestation for an access token. As tokens expire, it requests new ones.

```swift
let model = ClaudeLanguageModel(
  name: .sonnet5,
  auth: .appAttest(clientID: "clid_...")
)
let session = LanguageModelSession(model: model)
```

He supplies only the client ID of the app integration registered in the Claude Console, and he tests on a physical device, which App Attest requires.